**Caching is switched on. Am I done, or does it need upkeep?**

*We enabled Claude prompt caching last quarter and haven't looked since.*

Keep an eye on it. Analyze your cache hit rates regularly and adjust the strategy as needed. The `usage` object gives you the raw numbers: `cache_read_input_tokens` counts tokens retrieved from the cache, and `cache_creation_input_tokens` counts tokens written to new entries.

When reads look lower than you expect, turn to cache diagnostics. With that feature, the Claude API compares consecutive requests and reports where the prompt prefix diverged, so you learn which part of the prompt changed. It automatically handles many of the steps on the manual troubleshooting list, which includes confirming that cached sections are identical across calls and that breakpoints sit on unchanging blocks.